Five steps lead from a request for diligence meeting preparation to a finished prep document. Claude first collects the context of the meeting, then writes a list of questions, then adds benchmarks and context, then marks the red flags worth probing, and finally assembles the output. This sequence is the workflow of dd-meeting-prep, a skill in the private-equity plugin of Anthropic's GitHub repository anthropics/financial-services.